**Q: My manager assumes all of Claude Ship is still in beta. Is that right? We'd like to know which parts are GA before we roll it out on our GitHub repos.**

Only partly. The three Claude Ship agents have different release statuses. Code Review, which posts findings as inline comments on GitHub pull requests, is generally available. The other two are in public beta: PR Steward, which pushes commits that fix failing checks, merge conflicts, and review comments, and Claude Approvals, which checks pull requests against an approval policy that you write.

All three are for organizations on Team and Enterprise plans. The recommended rollout turns on one agent at a time in one repository, starting with the generally available Code Review, then PR Steward, then Claude Approvals.